PhD-level experts answering within their own field reached 65% on a set of 448 multiple-choice questions spanning chemistry, physics and biology. The questions are used to test an AI model's expert knowledge. Among the four science benchmarks (standard tests for AI models) that Claude Academy's AI Fluency for Scientists (beta) covers, this one is called GPQA.